Memory stores are the Claude Managed Agents feature that gives an agent persistent memory across sessions. By default, a Managed Agents session begins with a fresh context, and whatever state the agent built up disappears when the session ends. A memory store carries information such as user preferences, project conventions, prior mistakes and domain context forward to later sessions. The feature's release status is beta, and that status is the same on every model that supports it.